`_summary` is the fourth sheet of the Excel workbook that the tabular-review skill in Anthropic's corporate-legal plugin produces. Per the skill's Excel Output Spec, it contains the document count, column count and run date; per-column counts of answered, not_present, unclear and needs_review; a list of the columns that the normalization pass flagged; and the verification reminder text.